**Picture-in-picture in Claude Desktop**

Picture-in-picture for videos was removed in Claude Desktop v7.37095.0, released 2026-11-24. The removal applied to videos in pages shown in the app, and those pages included the ones opened in the built-in browser. It was listed among the General changes of that release rather than under the Code, Cowork or third-party (3P) groups.